The `limits` list holds the configured numbers for each rate limit group returned by the Rate Limits API, part of the Claude Admin API. Every item is a `{type, value}` pair. The `type` identifies the limiter, such as `requests_per_minute`, `input_tokens_per_minute` or `output_tokens_per_minute`, and `value` is the configured limit. The values below come from an example response.

```json
{
  "limits": [
    { "type": "requests_per_minute", "value": 4000 },
    { "type": "input_tokens_per_minute", "value": 10000000 },
    { "type": "output_tokens_per_minute", "value": 800000 }
  ]
}
```